Before requesting Full HD video in the Zoom Video SDK for Web, the Zoom plugin's example code confirms that the device can handle HD. With WebRTC mode already enabled in `client.init()`, the call to `attachVideo()` with `VideoQuality.Video_1080P` runs only when that device check passes. The check is a method on the media stream named `isSupportHDVideo()`.

```javascript
if (stream.isSupportHDVideo()) {
  const hdElement = await stream.attachVideo(userId, VideoQuality.Video_1080P);
}
```